How a container gets configured in Claude Managed Agents is described in a template, separate from the agent's model, system prompt and tools. Those agent settings live on the Agent at `/v1/agents`. The container provisioning configuration lives in its own resource, which a session names when it is set up and from which the tool execution workspace is provisioned. That template is the Environment, managed through `/v1/environments`.